Order matters when an MCP server suggests multiple model names for a sampling request: evaluating them in sequence and taking the first match is a MUST for the client. The cost, speed and intelligence numbers come second, since name suggestions SHOULD be prioritized over them, although a client MAY turn to the numbers when a match is ambiguous. Model Context Protocol version 2026-07-28 sets these rules for the `hints` field of `ModelPreferences`, an advisory type deprecated under SEP-2577.